Homepage concepting, daily Slack summaries and Jira triage were three jobs Zapier was turning into reusable skills, meaning saved instructions a team can load rather than re-prompt each time. The homepage skill was aimed at product marketing (PMM) and addressed voice, positioning and the structure of the page. These examples came from Joe Stych, Head of Product Marketing at Zapier, speaking in Anthropic's Q&A on how Zapier's teams use Claude Cowork.